**What stops when "Scheduled tasks" is off**

Switching off the admin setting "Scheduled tasks" affects two Claude products. Members lose the ability to create tasks that run Claude Code in the cloud on a schedule or from a webhook, and Cowork's scheduled tasks in the cloud are disabled as well. Scheduled tasks belonging to Claude Tag are the exception, since they may keep running. To check the enforced state, call the Compliance API's Get effective organization settings endpoint and read the boolean `claude_code_routines_enabled`.